When humans build on the strengths of AI, and AI builds on the strengths of humans, the results are at their most powerful. Both sides contribute in this view of collaboration. It is a position held by the Claude Academy course "AI Fluency: Framework and Foundations", which teaches the AI Fluency Framework and its four core competencies, the 4Ds.